A Breezing API key is the credential that the Breezing connector uses to give Claude access to Breezing's crypto accounting data. The user creates the key in company settings and scopes it to the companies they choose. Each of those companies gets either read or write permission. The user can revoke the key at any time.